**Decision Guide: Matching a Task to Tool Names in the Ahrefs Plugin for Claude**

The Ahrefs plugin's listing in the Claude marketplace names four uses: discovering keyword opportunities, comparing competitor performance, auditing link profiles and measuring share of voice in LLM (large language model) responses. It gives its tools by name only, so the pairings below rest on those names.

**If the task is finding keyword opportunities,** look at the six Keywords Explorer tools. For a general view there is `keywords-explorer-overview`. For other terms around a keyword, the names to know are `keywords-explorer-matching-terms`, `keywords-explorer-related-terms` and `keywords-explorer-search-suggestions`. For volume, one tool is named for country, `keywords-explorer-volume-by-country`, and one for history, `keywords-explorer-volume-history`.

**If the task involves a project or its competitors,** look at the management tools. Projects appear in `management-projects` and their keywords in `management-project-keywords`. A user comparing competitor performance will find competitors named in `management-project-competitors`.

**If the task involves keyword lists or locations,** the management group also includes `management-keyword-list-keywords` and `management-locations`, which bring that group to five tools.

**If the task concerns crawler addresses,** two tools carry IP in their names: `public-crawler-ips` and `public-crawler-ip-ranges`.

**If none of these fit,** two standalone tools are also listed for the Ahrefs plugin, `batch-analysis` and `doc`.

Link profile audits and share of voice measurement are the other two uses that the listing states. A link profile is the set of links pointing to a site, and share of voice here refers to a brand's portion of the presence in LLM responses.